**When does the clock start and stop for time to fill in the recruiting-pipeline skill? And how is offer acceptance measured?**

Time to fill runs from the day the requisition, or req, opens to the day the offer is accepted. The `recruiting-pipeline` skill in Anthropic's HR plugin, found in the anthropics/knowledge-work-plugins repository, words it as "Days from req open to offer accepted", so the end point is acceptance rather than the extending of the offer. Offer acceptance rate is defined in the same skill as offers extended versus offers accepted. Both belong to the five metrics that the skill lists for tracking a recruiting pipeline.